**Device wipe when offboarding a Claude Code developer**

Wiping a computer with the organization's device management tool removes all of the Claude Code session data stored on it. An administrator in a HIPAA-ready organization, meaning a Claude Enterprise organization that handles protected health information under a Business Associate Agreement with Anthropic, can use a wipe when offboarding a developer. Two other steps fall short: removing the developer's seat or account deletes nothing on the machine, and `/logout` doesn't delete session data either. A wipe covers the computer only. Cloud sessions are stored on Anthropic's servers, and Remote Control transcripts are stored there as well as locally.